**Drafts wait for the advisor**

A note, an email or a CRM update that Claude prepares for a financial advisor remains a held draft until that advisor gives approval. Two other actions are ruled out altogether, since placing trades and moving money are things Claude does not do. These statements come from Anthropic's page describing Claude for Financial Advisors, its plugin for advisory firms.